**Two additions that let a Messages API request consult a stronger model**

An existing Claude Messages API request needs two changes before its model can ask a more intelligent model for guidance. One is a beta header, `advisor-tool-2026-03-01`. The other is an entry in `tools` that identifies the model to consult:

```json
"tools": [
  {"type": "advisor_20260301", "name": "advisor", "model": "claude-opus-4-8"}
]
```

The top-level `model` keeps pointing at the model that does the work, known as the executor, while the ID inside the entry selects the advisor. Together these changes switch on the advisor tool, which is in beta.